**Usage limits and length limits in Claude**

Usage limits and length limits are the two kinds of limits that a person can run into when working with Claude, and they operate in different ways. A usage limit governs how much you can interact with Claude over a specific period of time. A length limit is tied to the context window, meaning the amount of information Claude can work with inside one chat. The first is measured over time, while the second concerns the size of a single conversation.